A survey-analysis tool loops over thousands of free-text answers, starting an asynchronous Claude request for each and uploading the result to slow storage in a callback. Partway through, the loop itself begins to stall, although no line in it is supposed to wait.

The cause lies in the Anthropic Java SDK's completion executor, the set of threads in each client that starts async requests, processes responses and runs callbacks chained with methods such as `thenApply`. By default it has up to 64 threads. Once all 64 are occupied, here by blocked uploads, new work runs on whichever thread submits it. That can block the thread that made the call, like this loop, or one of the HTTP client's threads.

Blocking callbacks call for a custom executor, passed with the `completionExecutor` builder method in the latest SDK version: `Executors.newVirtualThreadPerTaskExecutor()` on Java 21 or later, or `Executors.newCachedThreadPool()` before that.